A subtitle-cleanup service plans a gradual rollout: half of its jobs stay on Claude Fable 5.1 while the other half move to Claude Fable 5.2. A second, verified team in the company is doing the same with Claude Mythos 5.1 and Claude Mythos 5.2. The developer asks whether old and new traffic will compete for one allowance.

The answer differs by family. Claude Fable 5.2 has a rate limit of its own, apart from the combined limit shared by Claude Fable 5.1 and Claude Fable 5. Jobs moved to `claude-fable-5-2` stop counting against that older pool.

Claude Mythos 5.2 gets no separate limit. It shares one combined rate limit with Claude Mythos 5.1 and Claude Mythos 5, so the second team's traffic to `claude-mythos-5-2` and to the earlier Mythos models has to be planned as a single total.